**Q: I finished `/install-github-app` and picked "Yes, make these changes," so I figured I was done. But tagging Claude does nothing. What did I miss?**

Most likely the pull request. Selecting **Yes, make these changes** confirms the planned changes that Claude Code listed, but it doesn't turn on the Claude Code GitHub Action workflows. Claude Code pushes a branch containing the workflow files, already set to use your secret, and opens GitHub with a pull request ready for you to create.

Two steps remain for you: create that pull request, then merge it. The workflows turn on at that point. To test mentions afterward, tag `@claude` in an issue comment.